**Organization resources with a narrow method set in the Anthropic TypeScript SDK**

Several resources under `client.organization` in the Anthropic TypeScript SDK offer fewer operations than a full create, read, update and delete set. In the signatures below, `{ ...params }` stands for the request's parameter object.

RBAC (role-based access control) roles can only be read. `client.organization.rbacRoles.retrieve(rbacRoleID)` sends GET /v1/organizations/rbac_roles/{rbac_role_id} and returns one `RBACRole`. `client.organization.rbacRoles.list({ ...params })` sends GET /v1/organizations/rbac_roles and returns an `RBACRolesPageCursor`. The SDK lists no method that creates, updates or deletes a role.

A role's permissions sit one level deeper. `client.organization.rbacRoles.permissions.list(rbacRoleID, { ...params })` takes the role ID and returns an `RBACRolePermissionsPageCursor` from GET /v1/organizations/rbac_roles/{rbac_role_id}/permissions.

Plugin shares have a single method. `client.organization.plugins.shares.list(pluginID, { ...params })` returns a `PluginSharesPageCursor` from GET /v1/organizations/plugins/{plugin_id}/shares, and nothing else is defined on `shares`.

Plugin marketplaces fall in between, because they can be changed but have no create or delete method in the SDK. Under `client.organization.pluginMarketplaces`, `retrieve(marketplaceID, { ...params })` uses GET /v1/organizations/plugin_marketplaces/{marketplace_id}, and `update(marketplaceID, { ...params })` uses POST on that path. Each returns a `PluginMarketplace`. The collection comes from `list({ ...params })`, which calls GET /v1/organizations/plugin_marketplaces and returns a `PluginMarketplacesPageCursor`.

| Resource | Read methods | Update | Create or delete |
|---|---|---|---|
| RBAC roles | `retrieve`, `list` | none | none |
| Role permissions | `list` | none | none |
| Plugin shares | `list` | none | none |
| Plugin marketplaces | `retrieve`, `list` | `update` | none |